A product marketer named Tomás has kept the same Claude browser tab open for weeks. His company's Claude Enterprise organization was moved by Anthropic from Standard and Premium seats to the usage-based Claude Enterprise seat, and a coworker tells him to sign out and back in. Since his chats still look fine, he asks why he should bother.

Signing out and in again after the seat type migration has two purposes. It refreshes his Claude experience, and it makes sure that legacy settings from the old Standard and Premium seat structure are not still cached. Tomás loses nothing by doing it: conversations, projects, memories and uploaded files are all preserved through the migration. Once the migration is complete, he logs out of Claude, logs back in, and may see "Claude Enterprise" as the seat type label in his profile where "Standard" or "Premium" used to appear.